Claude identity verification data is not used to train Anthropic's models. Its sole uses are confirming who the user is and meeting Anthropic's legal and safety obligations. Collection is limited too: Anthropic asks for the minimum information required to verify a person's identity and does not collect more than it needs.